**An invalid option value keeps a Claude Code mod from loading**

Leaving a required option empty, or giving one a value that its field rejects (a number higher than `max`, for example), stops a Claude Code mod's hooks module from loading. Options are validated against the `userConfig` fields in `plugin.json`. To repair one, read the end of the error line for its `pluginConfigs` entry in `settings.json`, then supply or correct the value there. After the mod's name, the line reads `hooks module did not load: options do not fit plugin.json userConfig:` plus a reason.